**Gateway keys in `~/.claude/settings.json`**

`~/.claude/settings.json`, the Claude Code user settings file, can name a Claude apps gateway (a self-hosted service between Claude Code and the model provider) on machines with no managed settings. This requires Claude Code v2.1.295 or later. Each developer adds two keys:

```json
{
  "forceLoginMethod": "gateway",
  "forceLoginGatewayUrl": "https://claude-gateway.internal.example.com"
}
```

Running `/login` then opens the **Cloud gateway** screen on that address, and Enter connects. The first-connect TLS fingerprint prompt still appears. Claude Code doesn't read these keys from a project's `.claude/settings.json` or `.claude/settings.local.json`.